**My Claude API agent injects a short reminder each turn and deletes it on the next request to keep history tidy. Could that hurt prompt caching?**

It does. Caching matches on an exact prefix, and deleting last turn's reminder rewrites history that was already cached, invalidating everything after that point.

A fix that needs no beta is to append the reminder as a text block after the `tool_result` blocks in the user message and never delete it. Earlier copies stay in the transcript, so each request's prompt remains an unchanged prefix of the next.

On models supporting mid-conversation system messages, such as Claude Opus 5.6, the beta `mid-conversation-system-clear-at-2026-08-21` also offers a turn-scoped system message with `clear_at: "next_user_message"`, likewise left in the transcript.